**Q: Where do sign-in tokens for connected apps live when Claude Duet is working?**

They stay off the machine where the agent works. In connected apps, Claude Duet follows the design of Claude Managed Agents, Anthropic's infrastructure for running agents in production. Credentials used on your behalf, such as a sign-in token for a connected service, never enter the agent's machine. A placeholder for the credential sits there instead. A proxy outside that machine puts in the real value only as a request is made, which keeps the credential out of reach of the agent's work.